One reviewer on a GitHub pull request asks for a rename, and another questions the design. The rename is small, so it gets pushed and its thread resolved, as an added test would. The design-level comment, like any large request, gets a reply, with no push and the thread left unresolved, unless that reviewer states which change to make. Claude Code's PR Steward agent aims for this split by default, when it has no instructions from you.